Pointing Anthropic's directory at a different branch or tag for a plugin's releases is possible after submission, except while a reviewer has the plugin. The switch leaves the live version in place and cancels any publish request that is still pending. The newest commit on the new branch or tag is then scanned as a fresh version. To make the change, open the plugin's **Settings** tab in the developer portal at claude.ai/directory/manage, edit **Tracked branch or tag**, and select **Save**.